**Q: What happens if I ask `build-agent` in Anthropic's Small Business plugin for something huge, like running my whole month-end?**

"Manage my whole month-end" is the example the skill's capture guide uses for a request that is really several tasks. The `build-agent` skill tells Claude to say so and propose a split, because one oversized skill breaks in ways that are hard to find:

```
That's really three things: reconciling the accounts, chasing the gaps, and
writing the summary. Building it as one skill means it breaks in ways that are
hard to find.

Want to start with the reconciliation? It's the part that takes longest, and
the other two get easier once it exists.
```

The advice is to start with the piece that takes the most time by hand. According to the guide, momentum matters more than completeness here, and an owner with one working skill builds three more.